**Q: Reviewing a teammate's KMS key policy for Claude Platform on AWS. Who needs access in it, and when would we find out if it's wrong?**

For a customer-managed encryption key (CMEK), the AWS KMS key policy must grant access to this service principal:

```text
aws-external-anthropic.amazonaws.com
```

A mistake shows up when you attach the key to a workspace. The attach call performs an encrypt/decrypt round, which validates the key implicitly, and Claude Platform on AWS has no separate validation step. Registration doesn't reveal a policy problem, so a registered key may still have a policy that fails at attach time.

While reviewing, confirm too that the key is single-region and lives in the same AWS account and region as the workspace.